**Give me the short list: which questions does a health check on a Claude API eval have to answer?**

There are five, one for each group of checks:

- **Task design:** are the cases right?
- **Harness design:** is the scaffolding right?
- **Metrics hygiene:** are cost and latency measured correctly?
- **Grader design:** is the scoring right?
- **Can it detect the change you're after:** is there enough signal for the decision?

Answer each from the eval's code, config and data. A doubt about latency numbers falls under metrics hygiene, for example, while a doubt about whether the eval can support your choice between two prompts falls under the last group.